Workflow runs in a Claude Managed Agents (beta) session do not necessarily pick up again by themselves once the session has been interrupted with `user.interrupt`. They stay open, and they might wait until the client speaks to the agent. To get them moving, tell the agent to continue its runs, using a `user.message` event.